**An MCP server needs authentication after the credential store is readable**

Retrying after Claude Code failed to read its stored MCP credentials can produce a different result: the server says it needs authentication. At that point Claude Code has no usable sign-in for that server, and this is the case in which you should sign in again. The sign-in is interactive and can be done in two places. Inside a Claude Code session, run `/mcp`. From your shell, run `claude mcp login <name>` with the server's name.